`init-artifact.sh`, the setup script in Anthropic's web-artifacts-builder skill for claude.ai artifacts, produces a fully configured project:

```bash
bash scripts/init-artifact.sh <project-name>
```

The project uses React and TypeScript via Vite, and Tailwind CSS 3.4.1 with the shadcn/ui theming system. Path aliases (`@/`) are configured. More than 40 shadcn/ui components come pre-installed, all Radix UI dependencies are included, and Parcel is configured for bundling through a `.parcelrc` file.